Wedding planners using a seating-chart agent say it feels slow, yet every Claude API call in the developer's dashboard completes in a few seconds. The dashboard is reporting time to finish, which some call TTLT: how long a single response takes until it is complete.

For an agent, that per-response figure is the wrong unit. The wait that matters is the whole task, meaning every call in the loop plus everything between those calls. This agent calls the model, looks up guest lists, calls again, checks table sizes and repeats, and the planner sits through all of it. The developer should start the timer when the planner submits the request and stop it when the finished chart is ready. Per-call times remain useful for locating where the seconds go, but the task total is what gets judged.